Exotool is a plugin listed in the Claude plugin marketplace, at claude.com/marketplace/plugins/exotool. Its listing says that it lets users build secure, full-stack PWAs, short for Progressive Web Apps, by describing them. The work is split between two parties: Claude designs the app in the user's Exotool account, and Exotool compiles that design into code for both the device side and the server side.